A nightly job at Sofia's startup runs Claude Code on a server to tidy up dependencies. Nobody watches it, so a permission question has no one to answer it. Sofia doesn't want to approve everything in advance. She wants the usual rules to apply and anything doubtful to be refused.

Claude Code 2.1.259 (September 2, 2026) added a flag for unattended headless hosts like hers:

```
--permission-prompts none
```

With it, anything that would prompt is denied automatically. The active permission mode keeps deciding, and that includes auto mode. The flag therefore leaves the mode's own decisions in place and changes only the cases in which a person would have been asked, which become denials.

Sofia adds the flag to the job's headless `claude` command. She should expect that any step needing a prompt will be denied and not carried out.